# Four mistakes to avoid when correcting a Helm MCP tunnel's domain or ID

These errors concern a Claude Enterprise MCP tunnel on Helm whose server certificate was issued by the setup component. The commands assume the install name `mcp-tunnel`; substitute yours if it differs. Research preview tunnels need release 3.0.0 or later.

**1. Patching the Secret before the upgrade is ready.** Setup keeps the domain in the `tunnel-domain` key of the `mcp-tunnel` Secret, and this command clears it:

```bash
kubectl -n mcp-tunnel patch secret mcp-tunnel -p '{"data":{"tunnel-domain":null}}'
```

No new pod can start from that moment until setup passes. The sequence is therefore: prepare `helm upgrade` (with `--set setup.force=true` after `-f values.yaml`) without running it, clear the domain, run setup at once, wait for the rollout, restart the pods. Argo CD users skip the preparation and start a full sync without `setup.force`. The Docker Compose counterpart, `sudo rm data/tunnel-domain` on the first host, also calls for an immediate setup run.

**2. Requesting a setup token out of habit.** The rerun works without a valid setup token. The exception is when you obtained one for the correct tunnel.

**3. Improvising after setup fails.** Fix the setup error, then repeat the same command, or the same sync with Argo CD.

**4. Trusting the upgrade to replace the pods, or restarting too early.** The upgrade doesn't always replace them, so a restart closes the Helm steps. Three conditions come first: setup has passed, any rollout is over, and this listing contains no `Terminating` pod.

```bash
kubectl -n mcp-tunnel get pods -l app.kubernetes.io/component=gateway
```

Once all three hold, run:

```bash
kubectl -n mcp-tunnel rollout restart deployment/mcp-tunnel
```